Elastic Cloud Serverless, a plugin in the Claude marketplace, names six activities in its listing. According to that listing, users working through Claude can run ES|QL queries, explore indices, investigate logs, manage cases, create visualizations and orchestrate workflows. The listing follows these six with "and more," so it does not present them as the complete set.